The `/brief` skill in Anthropic's legal plugin has a specific rule for incidents that may involve a data breach. In that case Claude is told to flag the applicable notification deadlines in the incident brief. The skill offers one example of such a deadline: "72 hours for GDPR". The condition is that a breach may be involved, so the instruction applies before a breach has been confirmed.